**What each kind of MCP server reports as its origin**

Where an MCP server was defined determines the origin a TypeScript Agent SDK application sees for it. A server listed in `.mcp.json` shows up as `project`. One handed to the `mcpServers` option shows up as `dynamic`, unless it is an in-process SDK server. A server supplied by a plugin shows up as `plugin` and carries a scoped name shaped like `plugin:<plugin-name>:<server-name>`. Each of these strings is a value of `source` on `McpServerProvenance`, available in Agent SDK v0.3.274 and newer.